To change the model for just one stage of Anthropic's knowledge-wiki quickstart on Claude Managed Agents, a user sets that stage's environment variable. Extractors and the resolver follow `COOKBOOK_BUILD_MODEL`; analyzers and the organizer follow `COOKBOOK_CONSOLIDATE_MODEL`. The analysts take their model from `COOKBOOK_QUERY_MODEL`, the lead agent from `COOKBOOK_LEAD_MODEL`, and the baseline used in the notebook's "What it costs" from `COOKBOOK_BASELINE_MODEL`. When one model should run every stage at once, the variable to set is `COOKBOOK_MODEL`.